One last revision, with no grader cycle after it, may occur once the iteration limit is used up in Claude Managed Agents (beta). When an outcome (a rubric-graded task started by `user.define_outcome`) exhausts its `max_iterations`, the grader stops, the agent possibly revises a final time, and only then does the session turn `idle`. Deliverables are fetched after that transition. The stream signals this situation with a `span.outcome_evaluation_end` event whose `result` is `max_iterations_reached`.